Some transcripts survive Claude Code's age-based cleanup no matter how old they are, and those of a closed local Cowork session are among them. Deletion can still come from two directions. Claude Desktop is able to remove them, with the HIPAA configuration as one example. During an open session, Claude Code itself may clear transcripts the session has stopped using, as when a managed-settings value of `cleanupPeriodDays` applies there. Whether Claude Code deletes a Cowork transcript therefore depends on the session being open.